**Setup stalls before it starts**

Hana teaches high school chemistry and pays for her own Claude plan. She wants help analyzing her class's titration results, but when she tries to add Claude's science tools, the window that should guide her through setup never opens.

Hana is adding the plugins for Claude Science, a beta that needs a paid Claude plan. When the setup window doesn't open, the fix is to reload the page and try again. The same fix applies if a notice says that Claude Science couldn't be turned on.

A different message has one more step. If Claude shows **Claude Science needs to be set up first**, Hana reloads the page and then adds Claude Science at claude.ai/science.